**An `invalid_target` error at one customer only**

Amara's assistant app gets access tokens without trouble at one customer. At another, the same code is rejected with `invalid_target`. Her request never names which tool server the token is meant for.

The cause can lie in how the Model Context Protocol (MCP) Enterprise-Managed Authorization extension treats the `resource` parameter. When a client asks the enterprise identity provider for an ID-JAG (Identity Assertion JWT Authorization Grant), `resource` holds the MCP Server's resource identifier, and it is optional.

Leaving it out makes the outcome depend on the authorization server. One server may, for example, use a default resource, while another may reject the request with the `invalid_target` error from RFC 8707.

Amara can set `resource` to the MCP Server's resource identifier. The access token issued for that ID-JAG is then audience-restricted to that MCP Server.